Self-serve and sales-assisted are the two forms in which Anthropic offers the Claude Enterprise plan directly to organizations. Self-serve means buying online without sales involvement, and sales-assisted means working with Anthropic's Sales team. Both forms include the same features and the same seat pricing. They differ in how the organization purchases, pays for, and manages the plan, which covers the minimum number of seats, the payment methods, the accepted currency, and the timing of usage billing.